**How preserved thinking shapes harness design on Claude Fable 5.2**

A harness is the code around a model that builds each request, runs tools, and keeps the conversation history. Many harnesses written for earlier models rewrite that history freely: they swap the system prompt, update the tool list, or trim an old message. Claude Fable 5.2 uses preserved thinking, and such edits have a consequence. When the system prompt, the tools, or an earlier message differs from one request to the next, every thinking block located after the point of change becomes invalid.

The two APIs react differently by default. The Messages API rejects the request. The Message Batches API accepts it and drops the invalid blocks.

Two mechanisms shorten a long history without causing the error. One is context editing. The other is compaction, provided that no earlier turns are kept after the summary. Outside these two, the history should only grow at the end. An append-only history preserves all earlier thinking and keeps the cache hit rate high.

A harness that must edit earlier turns can ask the Messages API to behave like the Message Batches API. It sets `thinking.block_binding.prefix_mismatch_behavior` to `"drop_block"`, a beta option that needs the `thinking-binding-controls-2026-08-01` header.

Dropping blocks has a price. Anthropic tested the worst case, in which earlier thinking was discarded on every turn, and Claude Fable 5.2 did its thinking again and produced more output tokens. How much extra a real harness pays depends on how frequently it changes earlier turns, so a team should measure output tokens on its own tasks before depending on `"drop_block"`.